**Q: Would the non-fast deployment of the same Claude model work as my refusal fallback on Microsoft Foundry?**

A: Choose a different model. Fast mode on Microsoft Foundry has its own model IDs, so two conditions apply to every fallback you name. It should be a deployment of a different model from the one that refused, and it should be one without `-fast`.

Dropping `-fast` from your current model meets only the second condition, and a `-fast` deployment of another model meets only the first. The rule covers both client-side fallback, where the SDK middleware resends a refused request, and a retry that you write in your own code.